For a volunteer-coordination app, sign-up emails go to Claude and come back as JSON describing each volunteer. The rest of the PHP codebase expects a `Person` object, defined as a `StructuredOutputModel`, the SDK's class type for structured output. Responses are streamed, and the developer is copying fields over one at a time.

A single call replaces that copying in the Anthropic PHP SDK. Once `MessageAccumulator` has produced the complete message, take its text block as `$block`, decode the text, and pass the result to the model class's `fromArray` method:

```php
$volunteer = Person::fromArray(json_decode($block->text, true));
```

The `true` argument makes `json_decode` return an associative array, the form passed to `fromArray`. This manual step is needed because `parsedOutput()` is `null` on an accumulated message.